**Model names that embed an older model's ID**

A gateway or Microsoft Foundry model name sometimes includes the ID of a model older than the one actually served. On Claude Code releases earlier than v2.1.347, that naming can make auto mode's server-side checks fail, both for work returned by a subagent and for tool calls modified by a hook. Updating only to v2.1.347 isn't the answer, since some gateways see failures with it. The version to run is Claude Code v2.1.348 or newer.